Nadia, a backend developer porting a reporting service, has signed off on the test of her translation rules. She wants the bulk conversion to begin and asks what must be in place first.

The `code-migration` skill in Anthropic's Claude Code Migration Kit covers this point. After the stress test is signed off, Claude confirms that `migration/manifest.tsv` exists. That file should already be there, because the closing action of prompt 01, run during Step 1, generates it.

Claude then runs `prompts/04-translation-kickoff.md` with `scripts/queue_runner.mjs` as the queue. This begins Step 3 of the six-step process, translating everything. The kit's standing rules say queues live on disk. Before the kickoff, Claude also checks the "referee price", that is, whether the target language's typecheck is cheap, since a cheap typecheck dissolves the compile step into translation.